**What to write down before building on Claude**

Answering the customer's question, following the refund policy, and needing only light edits before sending: a team that wants Claude to reply to support tickets might list these as its standard. Once the list exists, the team can run the simplest build on Claude Platform, a single request, and see whether it falls short. Such a list is a description of what a good result looks like, and it gets written before anyone decides how much to build.